**What Yes uploads on Claude Code's transcript-share follow-up**

On the transcript-share follow-up, the optional question after Claude Code's session rating prompt, **Yes** uploads three things to Anthropic: the conversation transcript, any subagent transcripts, and the raw session log file from disk. Anthropic keeps them for up to 6 months. Known API key and token patterns are redacted first, but source code, file contents, and other conversation content go as-is. Sessions on Amazon Bedrock, Google Cloud's Agent Platform, Microsoft Foundry, or a signed-in Claude apps gateway write a local archive instead of uploading.